**Worked example: truncation and full bodies in Claude Code telemetry**

An engineer with OpenTelemetry monitoring already configured launches Claude Code like this:

```bash
export OTEL_ATTRIBUTE_VALUE_LENGTH_LIMIT="32000"
export OTEL_SPAN_ATTRIBUTE_VALUE_LENGTH_LIMIT="16000"
export CLAUDE_CODE_OTEL_CONTENT_MAX_LENGTH="20000"
export OTEL_LOG_USER_PROMPTS="1"
export OTEL_LOG_RAW_API_BODIES="file:/home/you/bodies"
export OTEL_LOG_MANAGED_SETTINGS="1"
claude
```

*Which length cap applies?* From v2.1.214, Claude Code caps content-bearing attributes at the smaller of `CLAUDE_CODE_OTEL_CONTENT_MAX_LENGTH` and the standard SDK limit `OTEL_ATTRIBUTE_VALUE_LENGTH_LIMIT`, which keeps the truncation marker inside the SDK limit. The `OTEL_SPAN_ATTRIBUTE_VALUE_LENGTH_LIMIT` and `OTEL_LOGRECORD_ATTRIBUTE_VALUE_LENGTH_LIMIT` variants are read the same way, and the smallest value set governs all signals. Here the cap is 16000, for log events as well as spans.

*Are responses logged?* They are. `OTEL_LOG_ASSISTANT_RESPONSES` is unset, so it inherits `1` from `OTEL_LOG_USER_PROMPTS`, and `assistant_response` events carry the model's text. Adding `OTEL_LOG_ASSISTANT_RESPONSES=0` would redact them.

*Where do API bodies go?* The `file:<dir>` form writes Anthropic Messages API request and response JSON to disk untruncated, and the `api_request_body` and `api_response_body` events carry a `body_ref` path. With `1`, bodies would be inline and cut at the content limit. The option is disabled by default, and those files can contain the whole conversation history.

*What does the last variable add?* On v2.1.274 or later, `managed_settings_resolved` events gain the redacted managed settings plus a SHA-256 digest computed before redaction. This too is off by default.

The response, raw-body, and managed-settings variables work from the shell, user settings, or managed settings. Project and local settings cannot turn them on.